**Three weeks away from the keyboard**

The maintainer of a beekeeping journal app is leaving for three weeks and worries that a planned signing key could be announced and put into use while the homemade log checker runs unattended.

For the Access Transparency transparency log (beta, Compliance API), Anthropic's published key fingerprints table announces a planned new key at least 30 days before it signs its first checkpoint (the log's signed statement). Reading the table just before leaving shows any planned key that starts during the trip.

In a planned rotation, the `log_keys` array from `GET /v1/compliance/transparency_log/keys` also lists the incoming key during that notice period. A key added beside the current one differs: `log_keys` shows it after it starts signing. Retired keys remain in the table with their service dates, so the maintainer can still identify them later.